**Does Anthropic keep an index of my tool catalog between searches?**

*Curious how the tool search tool works behind the scenes on `/v1/messages`. I assumed it builds a stored index from my tools the first time.*

It doesn't store one. Tool search is a server-side tool that Anthropic runs, and on each call it searches the tool definitions included in that request, in memory. Nothing is kept once the response is returned. You send the same `tools` array, deferred definitions included, on follow-up requests.

In data handling terms, the tool search tool on `/v1/messages` is eligible for zero data retention (ZDR), with restrictions that apply to Covered Models. HIPAA status is separate, and tool search is not HIPAA eligible.